The Horizon3 NodeZero listing in the Claude marketplace says the plugin can "rapidly launch assessments and ingest results to fuel agentic verification workflows." It presents the plugin as a way to make NodeZero a native part of a user's AI workflows. Three activities are named as possible without switching tools: launching tests, analyzing findings and confirming remediation.